Not every detail has to sit in an Agent Skill's main file. When there is more material than `SKILL.md` should carry, the author places it in separate files, which cost Claude no context tokens until they are read. The links to that material should be one level deep, meaning `SKILL.md` points to a file such as `reference/sales.md` directly rather than through a chain of other files. This selective loading of bundled content is called progressive disclosure, and its appropriate use is a pre-sharing check.